Freight quotes at a moving company come from a Java application built with Maven, where Claude turns a customer's list of belongings into a volume estimate. The `pom.xml` already declares the Anthropic SDK, and the developer wants to watch each model request print to the console.

OpenTelemetry tracing in the Anthropic Java SDK does this by emitting a span, a record of one operation, for each request. An existing `com.anthropic:anthropic-java` declaration should be updated to at least 3.27.0:

```xml
<dependency>
    <groupId>com.anthropic</groupId>
    <artifactId>anthropic-java</artifactId>
    <version>3.27.0</version>
</dependency>
```

The Gradle equivalent is `implementation("com.anthropic:anthropic-java:3.27.0")`.

If the application doesn't use the OpenTelemetry SDK yet, the build also gains `io.opentelemetry:opentelemetry-sdk` and `io.opentelemetry:opentelemetry-exporter-logging`, both at the latest version on Maven Central. Together they supply the OpenTelemetry SDK and the console exporter that prints the spans.